The moment a project tag key first had a given value is not always the moment the value was added to the key's list, since the value may have been set on a project first. The Claude Admin API for project tags, in beta for eligible Claude Enterprise organizations, records the first occurrence by either route. It appears as an RFC 3339 datetime in the `created_at` field of the `BetaProjectTagValue` object that Add Project Tag Value returns.